**Bytes, an address, or an upload**

A design team might have three images in three different places: a logo loaded in memory, a banner published on a website, and a mockup uploaded earlier through the Files API. Each has a matching way into a Claude Messages API request. Encoding the logo and putting the result in the request body is the `base64` source type. Passing the banner's web address is the `url` source type. Referring to the uploaded mockup is the `file` source type.